To learn why Claude Code left a commit or push to you on GitLab, Bitbucket, or Azure DevOps, read past the first few words of its message, since the cause comes right after them. Such a message begins `/ship didn't commit or push by itself` or `Nothing pushed:`, or, in VS Code and the Desktop app, `/ship didn't commit or push anything`. If you originally gave a base branch, give it again on the retry with `/ship` or `/steward`, as in `/ship origin/develop`.